**Default effort on Claude Opus 5?**

*Quick one. What's the default, and what does the migration tool suggest?*

Both answers are `high`. The `output_config.effort` parameter defaults to `high` on Claude Opus 5. When you run `/claude-api migrate`, the model migration subcommand of the `claude-api` skill, its effort calibration step recommends a starting effort value for the target model, and for Claude Opus 5 it points to that same default.

The recommendation depends on the model. For coding and agentic use cases on Claude Opus 4.8 and Claude Opus 4.7, the skill suggests starting from `xhigh`, so notes written for those two models give a different value from the `high` starting point on Claude Opus 5.